**Q: Which environment variables does the Zoom plugin list for an Android Meeting SDK integration?**

There are six. The Zoom plugin, a Claude plugin kept in the partner-built folder of Anthropic's knowledge-work-plugins repository on GitHub, has an Android Meeting SDK reference that names these:

- `ZOOM_SDK_KEY`: SDK signing identity
- `ZOOM_SDK_SECRET`: server-side signing secret
- `ZOOM_MEETING_NUMBER`: meeting identifier
- `ZOOM_MEETING_PASSWORD`: meeting passcode
- `ZOOM_ROLE`: signature role
- `ZOOM_ZAK`: host authorization token

They are not all needed in every case. The key, the secret and the role are always required. The meeting number is needed to join or start a meeting, the password is conditional, and `ZOOM_ZAK` is needed when starting a meeting as host.